**`implicit` and the default workspace**

`implicit` is a field in the membership record returned by the Claude API's beta Get Service Account Workspace Member endpoint. For the default workspace, the endpoint returns the implicit membership, marked `implicit: true`, when the service account has no explicit membership there:

```json
"implicit": true
```

If the service account was explicitly added to the default workspace, the endpoint returns that explicit membership along with its assigned role.